**Q: The crew job failed on my PR. If I tweak the title or description, will that kick off a fresh run and clear the red?**

No, an edit will not clear it. In the pull request review crew (`pr-review-crew` in anthropics/claude-quickstarts), editing the title or description reruns the crew in only two situations: the base branch changed, or the current head commit has no review yet.

An edit also never turns a failed crew job green. If the crew's last review of this head failed, the workflow run triggered by the edit fails too. Rewording the description therefore leaves a failed result for that head exactly as it was.